The kind of answer decides who or what should score it when you evaluate Claude models. A status limited to `on_track`, `at_risk`, or `delayed` can be checked exactly, so code handles it. A sentence describing a project's top risk has many valid wordings, so it goes to a second model known as an LLM judge. An answer that rests on judgment goes to a person, which gives the best quality but is slow and costly. All three are called graders.